**"This channel is now shared across multiple workspaces" (Claude Tag)**

Claude Tag, the Claude app in Slack, can post this message in a thread:

> This channel is now shared across multiple workspaces, so this thread's earlier session can't continue here. Please @-mention me in a new thread.

It means the Slack channel became shared after the thread's session started. That session is still bound to one workspace's configuration and can't continue in front of every workspace that now sees the channel. Mention Claude in a new thread, because new threads start under the channel's current sharing.